**The `status` field in `Agent` tool output (Claude Agent SDK for Python)**

`status` is the discriminator on the result of Claude Code's built-in `Agent` tool, which launches a subagent to handle a multi-step task. In the Python Agent SDK you read that result from `UserMessage.tool_use_result`. The field takes three values: `"completed"` marks a finished task, `"async_launched"` marks a background task, and `"remote_launched"` marks a task that Claude Code dispatched to a cloud session. The remote variant adds `sessionUrl`, a link to the cloud session, and `taskId`, which identifies it.

```python
def describe(result: dict) -> str:
    if result["status"] == "completed":
        return "finished"
    if result["status"] == "async_launched":
        return "running in the background"
    if result["status"] == "remote_launched":
        return f"{result['taskId']} at {result['sessionUrl']}"
```